**Claude gives a short reason with each ticket routing decision. I assumed that part can't really be measured. Can it?**

It can, through an explainability score. This criterion evaluates the quality and relevance of the explanations Claude offers for its support ticket routing decisions. Have human raters score the explanations on a scale, for example 1–5, and take the average. On that scale the goal is an average of 4 or higher. The explanations are worth grading because they help your team trust the automation and adjust it when needed, whereas many traditional ML models give little insight into how they reach a decision.